To give every Claude Managed Agents session a separate sandbox on your own infrastructure, you need a mechanism that launches those sandboxes. The SDK poller can do it, a spawn script can do it, and on Kubernetes the Helm chart can do it. Any of these three supports the one-sandbox-per-session pattern of self-hosted sandboxes, the beta feature that moves tool execution into your environment.